**Q:** My Go request to Claude came back with `pause_turn` in the middle of code execution. I'm not using any Agent Skills. How do I point the continuation at the container it was already working in?

**A:** Use the `OfString` variant of the `Container` union. In the Anthropic Go SDK it passes back a container id when no skills are loaded, which fits a `pause_turn` continuation and also fits keeping files across requests. With `next` as your follow-up `anthropic.MessageNewParams`:

```go
if response.Container.ID != "" {
    next.Container = anthropic.MessageCreateParamsContainerUnion{
        OfString: anthropic.String(response.Container.ID),
    }
}
```

The check matters because the ID is `""` when a response has no container. If you add skills later, move the id to `OfContainers.ID`, next to the `Skills` list. `OfString` is non-beta and works on `client.Messages.New`.